# Quick reference card: MCP connector servers and toolsets

Use this card when writing Messages API requests with the MCP connector, the beta feature that connects Claude to remote Model Context Protocol (MCP) servers.

## Server definition (an entry in `mcp_servers`)

| Property | Type | Needed? | Note |
| --- | --- | --- | --- |
| `type` | string | Required | `url` is the sole value currently supported |
| `url` | string | Required | Starts with `https://` |
| `name` | string | Required | Unique identifier for the server |
| `authorization_token` | string | Optional | OAuth token |

## Authentication

A server that requires authentication receives an OAuth Bearer token through `authorization_token`. A server that requires none needs only three properties:

```json
{
  "type": "url",
  "url": "https://example-server.modelcontextprotocol.io/sse",
  "name": "example-mcp"
}
```

## Toolset (an entry in `tools`)

An MCP toolset selects and configures a server's tools. Its shortest form has two properties:

```json
{"type": "mcp_toolset", "mcp_server_name": "example-mcp"}
```

This form selects everything: each tool on `example-mcp` is enabled with default configuration. Three narrower options exist:

* **Allowlist:** enable only specific tools.
* **Denylist:** exclude unwanted tools.
* **Per-tool configuration:** give individual tools custom settings.

## Pairing rule

No two servers share a `name`, and each `name` appears as the `mcp_server_name` of exactly one toolset.

| Toolsets that reference a server | Meets the rule? |
| --- | --- |
| None | No |
| One | Yes |
| Two or more | No |

Since a server gets just one toolset, all tool choices for that server belong in that one entry.